# Configuration warnings that originate in Claude Code managed settings

Managed settings are Claude Code settings that an administrator maintains and that an individual user can't change. When a configuration warning traces back to them, the user's task is to recognize the origin and pass the message on. Two warnings illustrate this, and the faulty entries have opposite effects.

The first concerns a `Bash` allow rule with a `*` before the rest of the command. Such a wildcard matches any text, including options inserted at that spot, and approves the result without a prompt. `Bash(git * main)` therefore covers `git -c core.fsmonitor=<script> diff main`, and git's `-c` and `--exec-path` options can run arbitrary commands. This mistake permits too much. Two labels reveal a managed origin: the full warning has `managed policy settings` in its parentheses, and selecting the rule in `/permissions` shows `From enterprise managed settings`. Since the user can't clear this warning, it goes to whoever maintains the managed settings.

The second concerns `crossSessionInbound`, a setting for cross-session messages that takes `"accept"`, `"hold"`, or `"refuse"`. An unrecognized value in managed settings is treated as `refuse`, the most restrictive of the three. Cross-session messages are turned away until an administrator corrects the entry.

The same error has a different result outside managed settings. If a typo such as `"reject"` sits in a user, project, local, or `--settings` file, Claude Code ignores the value and warns, and cross-session messages can be held for your approval for as long as it stays. You repair that case yourself by setting one of the three valid values or removing the key.